**Q: We'll go on serving this customer under the same user profile, just without EFS and without ZDR. What do I change, and in what order?**

Traffic comes first and the mark second.

1. Move the customer's requests off Enterprise Frontier Safeguards (EFS) by sending them through your workspace without EFS, still carrying the user profile ID.
2. Remove the eligibility mark from the user profile. Either turn off **EFS eligible** on the profile in the Claude Console, or remove the mark with the API.

For the API route, use the mark-removal request documented for zero data retention (ZDR), since the EFS request is the same. The user profile stays in place. This procedure fits only customers who won't be served with ZDR, because the same mark covers ZDR.